A finance director at a regional freight company is reviewing a proposal to rebuild the firm's aging dispatch software. The price is printed on the first page, and she struggles to see what the company gets back for it.

Anthropic's Code Modernization Playbook addresses this imbalance. Code modernization means moving legacy systems to modern programming languages, frameworks and architectures. The playbook argues that its costs are often front-loaded and visible, while its returns appear across several dimensions and compound over time. It names four: increased speed and scale of development, risk reduction, improved knowledge preservation and financial gains.

Following that argument, the director can ask the proposal's authors to set out expected returns under each of those four headings. She can also weigh them over time, since the playbook expects them to build up after much of the cost has already been paid.